Accessing data from Python code in Domino is the job of the `domino-data` SDK (`dominodatalab-data`). SQL queries and object storage go through `DataSourceClient`, dataset files go through `DatasetClient`, and the SDK also has `TrainingSets`. For help with using this SDK, the Domino Data Lab plugin in the Claude marketplace includes a component named `domino-data-sdk`.